**Reading a Stream Capture from a Claude Managed Agents Session**

Suppose that a connection to a Claude Managed Agents session (beta) opted in to live previews with `event_deltas[]` set to `agent.message`. The capture includes these lines:

```json
{"type": "event_start", "event": {"type": "agent.message", "id": "sevt_01abc..."}}
{"type": "event_delta", "event_id": "sevt_01abc...", "delta": {"type": "content_delta", "index": 0, "content": {"type": "text", "text": "Here is"}}}
{"type": "event_delta", "event_id": "sevt_01abc...", "delta": {"type": "content_delta", "index": 0, "content": {"type": "text", "text": " the summary"}}}
```

**Line 1** announces an upcoming message. This connection will not send a second `event_start` for `sevt_01abc...`, so the client can create its scratch buffer here once.

**Lines 2 and 3** are appended in arrival order under the key `(event_id, index)`, giving "Here is the summary".

**Then the deltas stop**, and later the buffered `agent.message` with the same `id` arrives holding several more sentences. This is what shedding under load looks like: a contiguous run of text from the start, then no further deltas for that event. The joined text still matches the beginning of `content[0].text`, since it is always a prefix, whether partial or whole. The client throws the scratch text away and renders the buffered content.

**After the buffered event**, nothing more comes for that `id` on this connection, so the buffer can be released. The accumulate-and-reconcile pattern depends on that ordering.

**What the capture lacks** is any preview of tool activity. Previews cover assistant text only, so tool use, tool results and MCP results are never previewed, however long they take.